# Decision guide: loading, streaming, callers and state for Claude API tools

Four choices come up when declaring tools in the Claude Messages API.

**Should the tool be in the initial system prompt?**
If it should not, set the optional boolean `defer_loading` to true. The tool is then left out of the initial system prompt and is loaded only when tool search returns it via `tool_reference`.

**How should a custom tool's input stream?**
The `eager_input_streaming` field on a custom `Tool` has three settings.

| Value | Result |
|---|---|
| true | Input parameters arrive incrementally as they are generated, with types inferred on the fly and no buffering of the full JSON output. |
| false | The tool does not stream, even with the fine-grained-tool-streaming beta active. |
| null (default) | The beta headers determine the behavior. |

**Which values can go in `allowed_callers`?**
This optional array exists on a custom `Tool` and on `WebFetchTool20250910`. It accepts `"direct"` and three code execution values: `"code_execution_20250825"`, `"code_execution_20260120"` and `"code_execution_20260521"`.

```json
{"allowed_callers": ["direct", "code_execution_20260120"]}
```

**Does Python state need to survive between requests?**
REPL state persistence keeps the Python interpreter's state, such as variable bindings, from one request to the next. It applies with programmatic tool calling, and the requests have to reuse the container. Version `code_execution_20260120` of the code execution tool, declared with `CodeExecutionTool20260120`, adds this feature to `code_execution_20250825`. Anthropic's reference describes `CodeExecutionTool20260521` as having REPL state persistence too.